The `always_ask` permission policy in Claude Managed Agents (beta) holds each tool call until you approve it. That makes it the correct setting whenever a person has to approve every call. The `auto` policy is not a substitute. With `auto`, the server determines whether to allow a call, deny it, or ask you, so a call can run without anyone having approved it. The policy object looks like this in Python:

```python
"permission_policy": {"type": "always_ask"}
```